# Team Coding Standard: Building Prompts for a Claude API Chat Feature

These rules govern code that assembles chat requests for the Claude API with prompt caching. A *breakpoint* is a `cache_control` marker, and the *prefix* is the rendered prompt up to that marker.

**Rule 1. Design for prefix matching before writing the builder.** Caching matches on prefixes only. Altering anything in the prefix invalidates whatever follows the alteration, so position in the prompt is a design decision.

**Rule 2. Give each input a place according to how often it changes.**

| The input changes | Where it goes |
|---|---|
| Never | Early, ahead of any breakpoint |
| Once per session | After the global prefix, cached per session |
| Every turn | At the end, after the last breakpoint |
| Every request | Nowhere, or at the very end |

**Rule 3. Justify every per-request value.** Timestamps, UUIDs and random IDs fall in the last row. Delete them from the prompt where possible; one that has to stay goes at the very end.

**Rule 4. Mark the newest turn.** In a multi-turn conversation, set the breakpoint on the final content block of the turn appended most recently:

```json
// Last content block of the last user turn
messages[-1].content[-1].cache_control = {"type": "ephemeral"}
```

The request that follows can then reuse the entire conversation prefix that came before it.

**Rule 5. Expect hits to build up as the chat lengthens.** A breakpoint from an earlier turn remains a valid read point after new turns are appended, so cache hits accrue incrementally. Rule 1 still applies: editing an old turn changes the prefix and invalidates what comes after the edit.